Reviewing a new spreadsheet-reporting agent, Farid wants to confirm how its tools are configured and whether its skills came from Anthropic or from his own team. He was about to ask the author for screenshots.

The Create Session response in Claude Managed Agents (beta, `POST /v1/sessions`) lists both under `agent`. In this sample, the toolset has the type `agent_toolset_20260401`, an empty `configs` array, and a `default_config` that is enabled with the `always_ask` permission policy.

```json
{
  "tools": [
    {
      "type": "agent_toolset_20260401",
      "configs": [],
      "default_config": {
        "enabled": true,
        "permission_policy": {"type": "always_ask"}
      }
    }
  ],
  "skills": [
    {"skill_id": "xlsx", "type": "anthropic", "version": "1"},
    {"skill_id": "skill_011CZkZFNu9hAbo3jZPRgTmx", "type": "custom", "version": "2"}
  ]
}
```

Each skill entry has a `skill_id`, a `version` and a `type`. Farid reads `"anthropic"` as an Anthropic-managed skill, such as `xlsx`, and `"custom"` as a user-created skill with a `skill_` ID.